Comparative latency is a rating of how quickly each Claude model responds relative to the others in the current lineup. Claude Fable 5.2 and Claude Opus 5.6 are rated Moderate, Claude Sonnet 5.6 is rated Fast, and Claude Haiku 5.5 is rated Fastest. The rating is relative and not a fixed time: the actual latency of a request depends on prompt length, output length and thinking effort.